For a construction-bidding tool, a developer wrote a splitter that cuts each tender package into small pieces and summarizes them one by one. The summaries miss links between the written specifications and the scanned site drawings, because no single request sees both.

Claude Fable 5.2 (`claude-fable-5-2`) has a context window of 1M tokens, the amount of material it can work with in one request. It accepts text and images as input, so the specifications and the drawings can go in together when the package fits within that window.

Two limits shape the design. The model produces text only, so the result can be a written bid analysis but not a revised drawing image. Output is also capped at 128K tokens on the synchronous Messages API, so a deliverable longer than that has to be generated across more than one request.